**`retrieve()` gave me a spend limit whose `amount` is `None`. That means the person is unlimited, right?**

Not necessarily. In the Claude Enterprise Spend Limits API, a null `amount` on a configured row, which is what `retrieve` returns, means only that no numeric limit is set there. Handle it in your Python code with a neutral label:

```python
import anthropic

client = anthropic.Anthropic()

spend_limit = client.beta.organization.spend_limits.retrieve(
    "spl_01AbCdEfGhIjKlMnOpQrSt"
)
amount = spend_limit.amount or "none"
```

To learn what the member can spend, read their effective row from `GET /v1/organizations/spend_limits/effective`. There, `null` means unlimited and `"0"` means the member cannot use Claude beyond their plan's included usage. Both calls need an Enterprise Admin API key with the `read:spend_limits` scope.